A measurement that shows up in a visit's routine vitals or history does not, by itself, justify a CPT Category II tracking code on the claim. These codes, four digits plus the letter F (####F), belong to encounters that are part of a quality-reporting workflow. That position comes from the procedure-coding skill in Anthropic's anthropics/healthcare repository on GitHub, whose heading on the topic says Category II follows the "same rule as quality G-codes", meaning the HCPCS Level II codes that report participation in a quality program.